A tool result that fails to reach a Claude Managed Agents session (beta) has different consequences depending on the TypeScript client. In the basic streaming loop for custom tools, the failed send stops the loop. Retrying is built into the reference custom tool loop (`@anthropic-ai/sdk` 1.19.0 or later): it raises the SDK's retry count as shown below and resends after a 10-second wait. Errors that a retry can't change, such as an archived session, are logged and dropped, while 401 and 403 are thrown.

```typescript
const sessions = client.withOptions({ maxRetries: 10 }).beta.sessions;
```